To simplify maintenance, a pet-sitting marketplace wants one model behind two Messages API features. Sitter matching runs on Claude Sonnet 5, and quick message tagging runs on Claude Haiku 5.5. The developer expects two separate lists of fixes for Claude Sonnet 5.6 (`claude-sonnet-5-6`), but the three biggest changes are shared:

- Thinking can't be disabled. Omit `thinking` or set its type to `"adaptive"`.
- Forced tool use, meaning a tool choice of `any` or `tool`, returns errors. Use `auto` or `none`.
- Edits to earlier turns return errors. When sending thinking blocks back, keep everything before them unchanged.

Pricing is where the features differ. Input and output prices match Claude Sonnet 5, so matching keeps its rates, although default effort (how much the model thinks) drops from `high` to `medium`. Tagging pays a higher price per token than on Claude Haiku 5.5.